# Reference: removing the Claude for Outlook add-in

The place where you uninstall Claude for Outlook, the add-in that puts Claude in your Outlook inbox and calendar, depends on which Outlook client you use.

| Client | Where to remove Claude |
|---|---|
| Outlook on the web | Apps page |
| New Outlook on Windows | Apps page |
| Classic Outlook on Windows | Apps page or the Add-Ins for Outlook dialog |
| Outlook on Mac | Add-Ins for Outlook dialog, opened in a browser |

## Through the Apps page

1. Select More Apps on the navigation bar, or All Apps on the ribbon.
2. Select Add apps.
3. On the Apps page, select Manage your apps.
4. Find Claude, select More options, then select Remove.

## The classic Outlook variation

In classic Outlook, the button that follows All Apps reads either Add Apps or Get Add-ins. Your version or account type determines which one you see. Get Add-ins does not lead to the Apps page. It opens the Add-Ins for Outlook dialog, and you remove Claude in that dialog.

## On a Mac

Outlook on Mac users go to a browser, open https://aka.ms/olksideload to reach the Add-Ins for Outlook dialog, and remove Claude there.

## No remove option

If you followed the path for your client and there is no option to remove Claude, your administrator manages the add-in. Ask the administrator to remove it for you.